Customers of an appliance-repair service ask its chat for an estimate and get silence. Logs show that Claude requested the estimate tool, the Python code ran it, and a `tool_result` message (the user turn carrying the tool's output) joined the history.

One step of client-side tool use is missing. Appending to a local list sends nothing to the Claude API, so a second `messages.create` call is needed. Anthropic's support chatbot example makes it through `generate_message`, its wrapper around that call, which reuses the model (`claude-opus-5-6`), system prompt and tools:

```python
follow_up_response = self.generate_message(
    messages=self.session_state.messages,
    max_tokens=2048,
)
```

`self.session_state.messages` is the updated history. The chatbot takes the text of the first `text` block in the follow-up as `response_text`, then saves and returns it:

```python
self.session_state.messages.append(
    {"role": "assistant", "content": response_text}
)
return response_text
```

The repair service can show that text to the customer.